Three bug reports land on the maintainer of a comic-script tool that starts each Claude Opus 4.5 reply with hand-written text. A template ending in `"Panel 1: "` errors out. A variant requesting schema-shaped JSON errors out too. A third succeeds but never shows any reasoning.

All three trace to limits on a prefill, the `assistant` message placed last in `messages`, which the Claude Messages API applies on Claude 4.5 and earlier models:

- **Trailing whitespace:** a prefill that ends in whitespace returns a 400 error, so the template becomes `"Panel 1:"`.
- **Structured outputs:** also setting `output_config.format` returns a 400 error, so the request keeps one of the two.
- **Extended thinking:** also setting `thinking.type` to `enabled` causes no error, but the API treats thinking as off and the response has no `thinking` block.

For the two 400 errors, the error's `message` says what caused it.